Claude artifacts, the designs, decks, docs, and similar items Claude makes for sharing, work differently depending on the app. Claude on the web and Claude Desktop let you create, edit, and share artifacts and start from a template. Claude Code can publish session output as an artifact or make designs and docs. In Claude for iOS and Claude for Android, you can ask for a design, deck, or doc in any chat, view it in the Artifacts tab, and edit it. Changing sharing settings requires Claude on the web or Claude Desktop.